**Who drives the conversation: `stop_reason` or `.until_done()`**

A tool-using agent on the Claude API may need several API calls to answer one request, so something has to decide when the work is finished. The Python SDK supports two arrangements.

In a hand-written agentic loop, the application decides by reading `stop_reason` on each response:

```python
while response.stop_reason == "tool_use":
    ...  # run the requested tools, append results to messages
    response = client.messages.create(
        model="claude-opus-5-6",
        max_tokens=1024,
        tools=tools,
        messages=messages,
    )
```

The value `"tool_use"` signals that Claude has asked for tools, which the code should run before the next call. When a response arrives with a different `stop_reason`, the `while` condition fails and the loop is over.

With the tool runner, the SDK decides. Functions decorated with `@beta_tool`, imported from `anthropic`, go into the `tools` list of a beta method, and `.until_done()` hands back the final message:

```python
final_message = client.beta.messages.tool_runner(
    model="claude-opus-5-6",
    max_tokens=1024,
    tools=[create_calendar_event, list_calendar_events],
    messages=messages,
).until_done()
```

Here `create_calendar_event` and `list_calendar_events` are the decorated functions themselves.

| Job | Hand-written loop | Tool runner |
|---|---|---|
| Calling the API repeatedly | Application checks `stop_reason` | SDK |
| Running tools | Application reads `tool_use` blocks (Claude's requests) | SDK calls the functions |
| Returning output | Application builds `tool_result` blocks and sets `tool_use_id` to the request's `id` | SDK formats and appends results |
| Reporting failures | Application sets `is_error` | SDK wraps errors |

The middle column lists the whole tool-use protocol, and a developer who writes the loop touches each piece directly. Under the tool runner the cycle of calling, running and appending happens internally, and the developer supplies the functions and the opening messages.